**Q: I've contributed to plenty of Python repos, and each has its own routine. What are the commands for formatting, linting and testing in anthropics/claude-cookbooks?**

Claude Cookbooks lists five make commands in its CLAUDE.md file:

```bash
make format        # Format code with ruff
make lint          # Run linting
make check         # Run format-check + lint
make fix           # Auto-fix issues + format
make test          # Run pytest
```

Two of them combine jobs: `make check` runs a format check plus linting, while `make fix` auto-fixes issues and formats the code. Tests run through pytest with `make test`. If you would rather skip make, the same file gives commands that run directly with uv:

```bash
uv run ruff format .           # Format
uv run ruff check .            # Lint
uv run ruff check --fix .      # Auto-fix
uv run pre-commit run --all-files
```